Turns that fail in the Claude tab of Claude Desktop on 3P with Amazon Bedrock, version 19.39161.1 or later, can trace back to rejected review requests. **Manual** mode sessions send requests asking the inference provider to review shell commands, and anything in the path that refuses them can break the turn. The component to check is the organization's own proxy, which should forward every request without altering it.